**Which reference answers which question about Claude Haiku 5.5**

Questions about Claude Haiku 5.5 (`claude-haiku-5-5`), Anthropic's model for high-volume, latency-sensitive tasks, tend to be sent to the wrong place. The table pairs each need with the reference that serves it.

| You want to know | Turn to |
| :---- | :---- |
| What instructions the model runs under on claude.ai and in the Claude apps | The system prompt, published in the Claude Platform release notes |
| How the model was evaluated for safety, and what was decided about deploying it | The Claude Haiku 5.5 system card |
| Its limits and capabilities, in a form that a program can read | The Models API |
| Its lifecycle status and retirement commitment | The model deprecations listing, which covers every Claude model |

The first two have similar names and different contents. The *system prompt* entry is the text that Claude Haiku 5.5 uses on claude.ai and in the Claude apps. The *system card* is a report on safety evaluations and deployment decisions. A product manager curious about the apps' instructions wants the first, and a colleague asking about safety testing wants the second.

The Models API is the choice when software is doing the asking. A script that needs the limits of Claude Haiku 5.5 can query them programmatically, with no person copying numbers by hand.

For the lifecycle question the short answer is two words: Claude Haiku 5.5 is listed as "Active (latest)".